**Our whole observability stack runs OTLP over gRPC. Can I point the Claude add-ins for Office at the same gRPC receiver?**

You can't. The Claude for M365 add-in does not support gRPC, because of constraints in the Office WebView, so your custom OpenTelemetry collector has to accept OTLP/HTTP. Traces and log records go to separate paths under the base URL that you configure:

```
{your_url}/v1/traces
{your_url}/v1/logs
```

The first path receives spans and the second receives log records. The add-in appends both paths itself, so the `otlp_endpoint` value should be a full URL that starts with `https://` and does not end in `/v1/traces`.